Suppose some requests in a Claude batch (many Messages API requests processed asynchronously) end with the stop reason `refusal` after a safety classifier declines them. Getting them to another model is work for the application: it collects the refused requests from the results and resubmits them, and a second batch is one way to do so. This manual step is needed because Message Batches have no server-side fallback.